**We're building the basics of an in-meeting app on Windows with Zoom's Meeting SDK: mic, camera, sharing, chat, the attendee list, recording and the waiting room. Which calls get us there?**

Each of those has its own getter on `IMeetingService`, the meeting service, as listed in the Zoom plugin's architecture guide from Anthropic's knowledge-work-plugins repository. Audio mute and unmute come from `GetMeetingAudioController()`, and video start and stop from `GetMeetingVideoController()`. Screen sharing uses `GetMeetingShareController()`, meeting chat uses `GetMeetingChatController()`, and participant management uses `GetMeetingParticipantsController()`. Recording and raw data are handled by `GetMeetingRecordingController()`, and `GetMeetingWaitingRoomController()` covers waiting room management. For example:

```cpp
IMeetingShareController* shareCtrl = meetingService->GetMeetingShareController();
```